Two columns, "tokens in" and "tokens out", make up the log table that a developer sketched for a homebrewing-recipe assistant. The "out" column maps cleanly onto Claude Managed Agents (beta): `usage.output_tokens` is the total output across all model calls in the session. The "in" column needs more room, because a session reports input in three places:

```json
"input_tokens": 5000,
"cache_read_input_tokens": 20000,
"cache_creation": {
  "ephemeral_5m_input_tokens": 2000,
  "ephemeral_1h_input_tokens": 0
}
```

`input_tokens` counts only uncached input across the session's model calls. Tokens read from the prompt cache appear in `cache_read_input_tokens`, and cache-creation tokens appear in `cache_creation`, split by cache lifetime. Logging `input_tokens` alone would record 5,000 for this session and omit the 20,000 cached reads and the 2,000 cache-creation tokens, so the table should give each kind its own column.